The `only` block under `web_fetch.url_sources.server_tool_results` belongs to `anthropic_beta_bedrock_agent`, a data source in the Anthropic Terraform provider that reads a Managed Agents agent on Amazon Bedrock. This read-only block contains a `tools` list of the tools whose results contribute URLs that may be fetched. Between 1 and 128 entries are allowed, each with a different name. An empty list is rejected, so allowing no tool's results is done with "none".

```text
tools.agent_toolset_20260401.configs.web_fetch.url_sources.server_tool_results.only
  tools  (Attributes List)
```